**Rules for skills, commands and agents inside an uploaded plugin**

*What does the Plugins API check in my skill files? Also, I have two commands both called `deploy` in different subfolders. Clash?*

For uploads to the Claude Enterprise Plugins API, each `SKILL.md` must have valid YAML frontmatter containing `name` and `description`, and neither value may include XML tags such as `<example>`. This applies to skills in `skills/` and in any path the manifest lists under `skills`.

```yaml
---
name: changelog
description: Summarizes merged changes.
---
```

Names must be unique among skills, among commands and among agents. A command or agent in a subfolder of `commands/` or `agents/` has the subfolder in its name, which distinguishes your two `deploy` commands. The exception is a file or subfolder that the manifest names directly, so check whether yours does.